**Q: A coworker and I were going through the Claude Messages API types, and she thinks the citations setting is switched on unless you turn it off. I couldn't remember either way. Which is it?**

It defaults to off. The `CitationsConfig` object has a single field, the boolean `enabled`, and its default value is `false`. A related type, `CitationsConfigParam`, also has a boolean `enabled` field, but there the field is marked optional, so a `CitationsConfigParam` can leave it out. A `CitationsConfigParam` with the setting turned on looks like this:

```json
{"enabled": true}
```